**Two agents to build on Claude: a simple lookup bot, and one that should run a tool only when our own rules allow it. Same approach for both?**

They call for different approaches. The lookup bot suits the tool runner, a beta helper in Anthropic's SDKs that handles the agentic loop, meaning the cycle of tool calls and tool results. It runs tools when Claude calls them, handles the request/response cycle, manages conversation state, wraps errors, and provides type safety and validation.

Your second agent needs conditional execution, which is a case for the manual loop, where your own code handles tool calls, tool results and the conversation. The manual loop is also the choice for human-in-the-loop approval and for custom logging.